**Q: We're on `claude-haiku-4-5-20251001` for some jobs and an older Opus for others. Is web fetch limited to the newest models?**

It is not, and your Haiku model supports the web fetch tool. The supported models in those families are:

- Opus: `claude-opus-5-6`, `claude-opus-5-5`, `claude-opus-5`, `claude-opus-4-8`, `claude-opus-4-7`, `claude-opus-4-6`, `claude-opus-4-5-20251101`
- Sonnet: `claude-sonnet-5-6`, `claude-sonnet-5-5`, `claude-sonnet-5`, `claude-sonnet-4-6`
- Haiku: `claude-haiku-5-5`, `claude-haiku-4-5-20251001`

Compare your older Opus ID against the first line. Support for web fetch is separate from support for dynamic filtering, where Claude runs code to trim fetched content before it enters the context window. Dynamic filtering is available with Claude 4.6 and later models and Claude Mythos Preview.